**No task visible by ID may be missing from the listing**

Suppose an MCP requestor can look up a task by its ID and see its status. Under the experimental tasks design of the Model Context Protocol's `2025-11-25` specification, that task cannot be left out when the same requestor lists tasks. The guarantee is stated per requestor, and it carries MUST strength. It comes from SEP-1686 (Tasks, created 2025-10-20, preserved as a historical record), which names the single-task lookup `tasks/get` and the listing method `tasks/list`.